**Is the email the only door into an agent's findings?**

*I'm documenting how our admins respond to risk detection on self-hosted Claude Managed Agents, and I'd like to list every way in.*

There are two. From the email, click **Review flagged agent**. Otherwise, go to the **Risk detection** page and select the risk there. Both lead to the flagged agent's findings.

Those findings are grouped by session, so your admins will see which session each one belongs to. Expanding a finding shows what the agent did, the evidence from the transcript, and a recommended fix.